**Q: For an agentic coding pilot, I figured we'd pick a few dozen developers who are already comfortable with AI tools. Sensible size and profile?**

Yes, that fits Anthropic's advice. "How to scale agentic coding across your engineering organization" recommends beginning with a pilot group of 20-50 developers who already use AI-assisted tools, which it calls super users. The group has several jobs: validating the technology against your codebase, identifying useful workflows, and developing the internal expertise that will help broader adoption. Anthropic suggests giving them time to experiment with common use cases and having them document the patterns they discover, covering both what works and what doesn't. The pilot should surface opportunities and challenges before access expands more broadly.